**Showing Android users whether Zoom AI Companion is on**

To let people in an embedded Zoom meeting see whether AI Companion is enabled, an Android app can tie an on-screen indicator to two nested checks. The outer one shows the indicator when AI Companion is enabled and hides it with `View.GONE` when it is not. The inner one runs only in the enabled case and reveals a badge if Smart Summary, the auto-generated meeting summary, is available. The Zoom plugin for Claude (`anthropics/knowledge-work-plugins`) shows this Java pattern in its meeting-sdk reference, using the Zoom Meeting SDK's `InMeetingAICompanionController`.

```java
InMeetingAICompanionController aiController = getAIController();

if (aiController.isAICompanionEnabled()) {
    aiIndicator.setVisibility(View.VISIBLE);

    if (aiController.isFeatureAvailable(AICompanionFeature.SMART_SUMMARY)) {
        summaryBadge.setVisibility(View.VISIBLE);
    }
} else {
    aiIndicator.setVisibility(View.GONE);
}
```